Halfway through a demo of a ski resort's shift scheduler, a colleague asks the developer a passing question. The agent has just rebuilt the weekend roster three times until it met every staffing rule, and she is curious whether a run like that falls under the arrangement where nothing is retained.

The scheduler uses outcomes in Claude Managed Agents, a beta feature in which a grader scores the agent's work against a rubric and the agent iterates. The accurate reply is that outcomes are not eligible for zero data retention (ZDR). There is a single exception: self-hosted Managed Agents under Legacy ZDR. Both parts of that condition matter, so the developer should not say that self-hosting alone qualifies. The roster session itself is a stateful resource, and its transcript persists until the developer deletes it.